**Exercise: predict the Claude API response**

The request parameters `temperature`, `top_p` and `top_k` were removed in Claude API version `2026-10-21`. Predict the outcome of each request below before reading the answers.

1. API version `2026-10-21`, any model, request includes `top_p`.
2. An API version earlier than `2026-10-21`, a Claude 4.7 or later model, `temperature` set to a non-default value.
3. An API version earlier than `2026-10-21`, Claude Mythos Preview, `top_k` set to a non-default value.
4. API version `2026-10-21`, none of the three parameters present, with the desired behavior described in the prompt.

**Answers**

1. The request fails with a 400 error. The version itself removed the parameter, so the choice of model is irrelevant.
2. This one also returns a 400 error. On earlier versions, the error depends on both the model and the value, and here both conditions are met.
3. The result is a 400 error again. The name Claude Mythos Preview carries no version number, which makes this case easy to miss, but the model follows the same rule as Claude 4.7 and later: non-default values are refused even before `2026-10-21`.
4. Nothing in this request triggers the parameter error. It follows the recommended replacement, which is to omit the parameters and use prompting to guide model behavior.

**What the cases show**

Case 1 fails because of the API version, while cases 2 and 3 fail because of the model. Those are the two mechanisms that end a deprecated parameter's life on the Claude API: removal for all models by a new API version, and rejection by a new model.